**Code review question: a teammate's PR "clears" dynamic workflows with the payload below. Approve?**

```json
{
  "type": "multiagent_20261001",
  "workflows": null
}
```

Request changes. In Claude Managed Agents (beta), when `agents.update()` merges a `multiagent_20261001` block into the stored one, `null` is a reset. The key goes back to its default, and every key nested inside it does too. For `workflows` the default is enabled, so this payload leaves dynamic workflows on, while also resetting whatever was stored inside the member.

If the goal is to stop the agent from having workflows, the PR should send `"workflows": {"type": "disabled"}`. If the goal is to leave the member alone, it should omit the key, because an omitted key keeps its stored value.